**Q: Which ledger calls does smb-onboard use to get country, currency and financial year?**

The smb-onboard skill in Anthropic's Small Business plugin names tools for five accounting ledgers. For QuickBooks it is `company_info`. Xero has two, `get_organisation_info` and `get_organisation_financial_year`. MYOB uses `myob_get_financial_year_dates`. NetSuite uses `ns_getSubsidiaries`, which supplies country and currency, and Claude asks the owner for the year end if the connector does not expose it. Zoho Books uses `get_organization`. Claude is told to read the organisation record once the first ledger connector is live, before the prove-value recipe runs, and to fill the owner profile's locale fields with whatever the connector exposes.